**Q: I copied a LiteLLM config that validates Entra ID tokens from Claude Desktop, and now we're switching to Okta. I assume I only swap the URLs?**

The URLs change, and so does the user ID claim. Entra ID setups use `oid`, while Okta needs `user_id_jwt_field` set to `sub`. Merge this into your LiteLLM `config.yaml`:

```yaml
environment_variables:
  JWT_PUBLIC_KEY_URL: https://YOUR_ORG.okta.com/oauth2/v1/keys
  JWT_AUDIENCE: YOUR_CLIENT_ID
  JWT_ISSUER: https://YOUR_ORG.okta.com

general_settings:
  enable_jwt_auth: true
  litellm_jwtauth:
    user_id_jwt_field: sub
    enforce_rbac: true
```

`YOUR_CLIENT_ID` is now the Okta application's client ID. JWT validation in LiteLLM requires a LiteLLM Enterprise license, a database, and a master key. With `enforce_rbac: true`, LiteLLM refuses a token that doesn't identify a user. It also rejects users with no LiteLLM user record, so records you create must use the Okta `sub` value as their user ID.